Tomás, a junior web developer at a ticketing startup, has loaded Zoom's chat bot code on a page and calls its functions on the very next line. A reviewer asks how he knows the chat is ready to accept those calls, and he has no answer.

According to the `build-zoom-virtual-agent` skill in the partner-built Zoom plugin for Claude (`anthropics/knowledge-work-plugins`), a Zoom Virtual Agent integration should wait for SDK readiness before calling any APIs. The skill names two ways to wait: the `zoomCampaignSdk:ready` event or `waitForReady()`. Either one is given as an option.

This wait is step three of the skill's six-step lifecycle. It follows configuring a campaign or entry ID in Virtual Agent admin and initializing the SDK in a web or WebView container. Tomás should move his API calls so they run only after one of those two readiness signals.